**Tools of the SAPUI5 MCP Server plugin**

The SAPUI5 MCP Server plugin in the Claude marketplace, an MCP server for SAPUI5/OpenUI5 development, provides ten tools. In the order that its listing gives them, they are:

- `get_guidelines`
- `run_ui5_linter`
- `get_api_reference`
- `get_project_info`
- `create_ui5_app`
- `get_version_info`
- `get_integration_cards_guidelines`
- `create_integration_card`
- `run_manifest_validation`
- `get_typescript_conversion_guidelines`

The plugin's stated uses are creating and validating apps, accessing API docs, and getting development guidelines.